Anthropic's Compliance API returns transcripts of Cowork and Claude Code sessions that run on users' machines. According to Anthropic's changelog entry of August 11, 2026, those sessions can now be part of an organization's audit process, "with some exceptions." Not every such case is therefore covered. The capability is in beta for Enterprise organizations.